Mods, the Claude Code plugins built from JavaScript or TypeScript event handlers, can work on the interface in two ways. A mod can draw an interface of its own that you can use, such as a pane beside the transcript or a band above the prompt, with tabs, buttons, and text fields. It can also replace or restyle parts that Claude Code draws itself, a tool call's row and the spinner being two examples.